**Honoring denies while letting traffic through an outage**

Two prompts show the difference. For the first, the organization's AI security server answers deny, and the request is blocked. For the second, the server can't be reached or its verdict times out, and the prompt goes to the model uninspected. One configuration of Claude Enterprise Inference hooks produces both outcomes: **Enforce verdicts** switched on, with **Mode** at the fail-open value **Allow the request**.